WorkOS is a plugin listed in the Claude marketplace. It supplies WorkOS integration skills that cover seven areas: AuthKit, SSO, Directory Sync, RBAC, Vault, Audit Logs, and migrations, along with API references. The listing describes the plugin in one line as "WorkOS integration skills for AuthKit, SSO, Directory Sync, RBAC, Vault, Audit Logs, migrations, and API references."